**What to record when comparing context strategies**

Judging compaction, tool-result clearing and memory against each other requires the same data from every run. The Claude Cookbook context engineering example (March 20, 2026) tracks how large the context was on each turn, which compaction or clearing events occurred, how often each tool was called, which file was read on which turn, and whether the context window ended the session:

```python
token_trajectory: list[tuple[int, int]] = []
events: list[dict] = []
tool_counts: dict[str, int] = {}
file_reads: list[tuple[int, str]] = []
hit_limit = False
```

`hit_limit` becomes True when the session stops at the window limit. These Python values match fields of the `SessionResult` namedtuple.